# Running out of room for new client areas

Olumide's consultancy sets up a separate area in its Claude Console organization for each client engagement. After years of short projects, he is counting how many more he can add.

Those areas are workspaces, and an organization has a limit of 100. Archived workspaces don't count toward the limit, so archiving the ones from completed engagements makes room for new ones. The Admin API does it from the Python SDK (`anthropic>=1.1.0`), authenticated with an `org:admin` OAuth token or an Admin API key:

```python
for w in client.beta.organization.workspaces.list(limit=1000):
    print(w.id, w.name)

client.beta.organization.workspaces.archive(workspace.id)
```

Here `workspace` is the one he has chosen to retire. Archiving is permanent and revokes every API key in the workspace, so he should verify its name first. The listing omits the default workspace, which `workspaces.list()` doesn't return.